**Questions and answers: what the proposal-builder skill looks for, by input**

The proposal-builder skill in Anthropic's Small Business plugin tells Claude what to extract from each kind of job information before it drafts a proposal.

*What gets read first on a drawing?*
The title block: revision, date, scale, and whether the sheet is preliminary or issued for construction. The skill's reason is that pricing a superseded revision means pricing the wrong job.

*Where do quantities on a plan sheet come from?*
They come from schedules and legends. Claude is not to measure the drawing. When no schedule exists and items have to be counted, Claude discloses that and presents the count as an assumption.

*What happens to notes reading "by others" or "NIC"?*
They mark the boundary of scope and are copied word for word into the proposal's list of what is not included.

*Does an RFP start with the scope of work?*
No, scope comes third. Submission mechanics (deadline, format, page limits, delivery method) are first, and mandatory qualifications (licenses, bonding, insurance limits, certifications, past-performance minimums) are second. Evaluation criteria with their weights follow the scope. Terms that carry cost come last: liquidated damages, retainage, payment timing, warranty length and prevailing wage. The skill views RFPs, RFQs and solicitations as compliance documents ahead of pricing documents, since a non-compliant response loses even at a perfect price.

*What matters in a call transcript?*
Five items matter: the customer's own words about what they want, reused so that they feel heard; constraints dropped in passing, which drive cost without appearing in a scope list; who really decides, which affects timeline and follow-up; budget signals; and grievances about the previous vendor, which the proposal should quietly address.